**Questions and answers: tools and access in the Pigment connector for Claude**

*What is it?*
Pigment is a connector, meaning an integration between Claude and another product, and it is listed in the Claude marketplace at claude.com/marketplace/plugins/pigment-connector. With it, a user analyzes business data from a Pigment workspace while staying in Claude.

*How many tools does it provide, and what are they called?*
There are three. A tool is a named operation that a connector makes available to Claude, and the Pigment connector's tools are:

- GetApplications
- FindAiMetrics
- QueryData

*What work does it support?*
According to the marketplace listing, users can do four things with their Pigment data: query metrics, surface insights, generate forecasts and create reports. The listing presents these four activities separately from the three tool names and does not say which tool serves which activity.

*What happens to the access rules a user already has?*
They continue to apply. The listing states that all requests respect the user's existing permissions and access controls, and it makes no exception for any of the four activities or any of the three tools.

*Where does a user begin?*
The Pigment page in the Claude marketplace has an "Add to Claude" link, which opens in a new tab.